A developer may need to decide which Zoom surface fits a use case, plan an integration that spans REST APIs, SDKs, webhooks, OAuth and MCP, or find out why an existing integration has broken. Each of these jobs, along with supplying deep reference material on individual Zoom products in a `skills/` directory, is a primary capability of the Zoom Plugin in anthropics/knowledge-work-plugins.